A customer running Claude Opus 5.6 on Claude Models on Google Cloud (Google managed) should ask the Anthropic account team to confirm Zero Data Retention (ZDR) for that model before relying on it, bucket or no bucket. On that platform, as on Amazon Bedrock, eligible customers can qualify for ZDR on Claude Opus 5.6 without owning a bucket. Those who do have one may find that the model's data isn't written to it by Enterprise Frontier Safeguards (EFS), which is in beta.